**`applyFlagSettings()`**

`applyFlagSettings()` in the Claude Agent SDK for TypeScript applies flag-settings overrides. Version 0.2.132 added support for `null` on top-level keys, which clears an override. Version 0.3.161 made it live-apply `agent` changes: switching the active agent, or passing `null` to reset it, takes effect on the next turn in a running session. The agent name below is an example.

```ts
applyFlagSettings({ agent: 'reviewer' }) // switch the active agent
applyFlagSettings({ agent: null })       // reset
```